# Worked example: a monorepo with nested `.claude/` directories in Claude Code

A repository keeps Claude Code configuration at its root and again inside one package:

```
repo/
  .claude/
    skills/
    workflows/
  web/
    .claude/
      skills/
      workflows/
```

A developer on Claude Code 2.1.178 (June 15, 2026) or later works on files under `web/`. Four changes from that release shape the session.

**Skills.** The skills in `web/.claude/skills` load because the work concerns files there. Suppose both levels define a skill with the same name. Neither is lost: the nested one appears in the form `<dir>:<name>`, so both stay available.

**Agents, workflows and output styles.** These resolve a collision differently. When names collide across nested `.claude/` directories, the definition closest to the working directory wins. With `web/` as the working directory, a workflow defined there beats a root workflow of the same name. Saving a workflow at project scope targets the closest existing `.claude/workflows/`, which here is `web/.claude/workflows/`.

**Starting a workflow.** The developer writes, "Our release workflow is slow." Nothing triggers, because 2.1.178 limited the workflow prompt keyword to explicit phrases such as "run a workflow" or "workflow:". A mere mention of the word no longer counts.

**Adding teammates.** The developer has turned on the experimental agent teams feature:

```bash
export CLAUDE_CODE_EXPERIMENTAL_AGENT_TEAMS=1
```

With that variable set, the session already has one implicit team. The release removed the `TeamCreate` and `TeamDelete` tools, so there is no setup step, and teammates are spawned directly through the Agent tool's `name` parameter. A `team_name` parameter on the Agent tool is still accepted, but it is ignored.